**I'm an instructional coach and pretty new to AI. Does Anthropic have free training for people in K-12, or is it aimed only at classroom teachers?**

Coaches are included. Claude for K-12 Academy offers free AI fluency content for K-12 teachers, coaches, and district teams. The content includes courses, guides, and classroom workflows. Anthropic updated the Academy for back-to-school in August 2026 and announced the update on August 28, 2026, together with the release of Claude for Teachers for U.S. K-12 schools and districts.